List Code Artifacts (`GET /v1/compliance/apps/code/artifacts`) in the Claude Compliance API orders Artifacts by identifier, not by creation time. As a result, an Artifact published while an export is paging through the list may land before the cursor, the position the export has already reached, and be omitted from that run. A point-in-time-complete export requires enumerating again after publishing quiesces, meaning once new publishing has stopped.